Sending the beta value once at the start of a session is not enough for an older Claude computer use integration, since every request has to carry it. A request using the beta tool `computer_20250124` needs `computer-use-2025-01-24`, and one using the beta tool `computer_20251124` needs `computer-use-2025-11-24`. In the Claude SDKs such requests use the beta namespace. Rust code supplies the value with `.add_beta()`, Java code with `.addBeta()`, C# and Go code with `Betas`, and the general name of the parameter is `betas`.